**`applies_to_all_workspaces` and per-workspace federation teardown**

`applies_to_all_workspaces` is a federation rule setting that changes what destroying `anthropic_federation_rule_workspace` accomplishes in the Anthropic Terraform provider. Ordinarily, `terraform destroy` on that resource disables the rule in the workspace concerned. If the rule has `applies_to_all_workspaces` set to `true`, it remains enabled in that workspace after the destroy. Deletion protection, on resources that have it turned on, stops destroy with an error before either result.